The eligibility check for Enterprise Frontier Safeguards (EFS, in beta) on Claude Models on Google Cloud (Google managed) is carried out by the platform, the company serving Claude to its own end customers. It downloads Anthropic's eligibility list, matches the end customer against it, and keeps the list's ID, which starts with `elst_`. This happens before the end customer's user profile is created. When no match turns up, the platform asks its Anthropic account team.